`baggage` is a W3C request header that holds key-value pairs, which OpenTelemetry calls baggage. The Claude API reads one entry from it, `user.id`, and sets that value on the request's API spans so that they point to one of your end users. Choose an opaque value such as `"4f2a"`. To protect user privacy, the API drops any `user.id` that contains an email address. For an organization with a HIPAA or FERPA data-handling restriction with Anthropic, the API doesn't set `user.id` at all.